**Deciding whether a finished job is safe to use**

A knitting-pattern assistant has moved its summarizing step into a worker thread so crafters never wait. The developer wonders if a finished thread is proof enough that old messages can be dropped. It isn't. This setup is background compaction (beta on select models, header `compact-2026-09-04`), and it tests `stop_reason` just as the regular, waiting compaction loop does. Only the value `"compaction"` means a summary was produced.

```python
def swap_in(history, summary, sent):
    if summary.stop_reason == "compaction":
        history[:sent] = [{"role": "assistant", "content": summary.content}]
```

In this Python function, `summary` is the compaction response and `sent` is the number of messages the request held. A response with any other `stop_reason` has no compaction block, so the function changes nothing and the full history stays as it was.